Two config files sit in the repository of a veterinary clinic's appointment-reminder tool. One feeds a credential to the service that calls Claude through a Claude SDK, and the other feeds the same credential to the CLI that the developer uses for quick tests. They keep drifting apart.

Both files are unnecessary, because the SDK and the CLI look in the same place. Each reads a Developer API key, the secret that lets code call Claude, from the `ANTHROPIC_API_KEY` environment variable automatically. In a bash shell, one line sets it:

```bash
export ANTHROPIC_API_KEY="sk-ant-..."
```

The developer swaps `sk-ant-...` for the full key created in the Claude Console. The reminder service and the CLI commands started from that shell then pick up the key. The `export` line covers the current shell session only.